**GNU screen and Claude Code selections**

GNU screen is one of the environments where Claude Code's fullscreen rendering, a research-preview mode of the CLI, copies mouse selections to the clipboard, and that includes long selections. Older releases had a limit: before v2.1.219, if you copied a selection longer than roughly 570 characters, GNU screen printed base64 text into the window instead of the text reaching the clipboard.